**We don't want self-hosted Claude Managed Agents servers marked unready just because the model provider credential went bad. Can those be decoupled?**

They can. `health.upstream_affects_readiness` (`CMA_HEALTH__UPSTREAM_AFFECTS_READINESS`) is `true` by default, which makes the readiness probe answer `503` while the inference provider, the service that receives the server's model calls, rejects the server's credential. Set it to `false` and a rejected credential no longer triggers that `503`:

```yaml
health:
  upstream_affects_readiness: false
```

A related setting, `health.check_interval` (`CMA_HEALTH__CHECK_INTERVAL`), controls how often the server checks that credential for the probe. Its default is `60s`, and the minimum is `5s`.